Two sign-offs were withdrawn on the same afternoon at a language-learning app company. The developer's chat bot then reported `passed` for one Claude security item and `not_attested` for the other, which looked like a bug.

Both answers can be right. On the Security posture page in claude.ai, whose results the Compliance API exposes for Claude Enterprise organizations, a sign-off is called an attestation, and the fallback without one depends on the kind of control.

An automatic control, such as `sso_enabled`, is checked by comparing its current value with the recommended value. With no attestation in effect, its result follows that check.

A manual control, such as `oauth_conditional_access`, is decided by a person because Anthropic cannot read the setting. With no attestation in effect, its result is Not attested (`not_attested`). Someone who can attest must do so on the page, because the API cannot make attestations.